**Organization plugins that stopped loading in Claude Desktop**

Plugins that an organization had installed through managed configuration may fail to load after an update to Claude Desktop v4.23118.0 (2026-11-05) or later. That release made a breaking change by removing the key `organizationPluginsUrl`, and its plugins stay unloaded even on devices where the key is still present. The fix is to move to the replacement key, `allowedPluginMarketplaces`.